**Onboarding memo: why our recipe-site comments go to Claude in groups**

Welcome to the community team. You will maintain the Python job that screens reader comments through the Claude API, and these are the cost choices behind it.

Comments on our recipes wait in a queue until the next publishing round, so nobody needs an instant verdict. That lets us moderate in batches: many comments go into one prompt, and Claude is asked which of them should be moderated. Grouping like this is a way to spend less, and it is meant for situations where real-time moderation is unnecessary.

The second saving is the model. Following Anthropic's batch moderation example, the job uses the Haiku model `claude-haiku-4-5-20251001`, which that example picks for lower costs:

```python
response = client.messages.create(
    model="claude-haiku-4-5-20251001",
    max_tokens=2048,
    messages=[{"role": "user", "content": assessment_prompt}],
)
```

Here `client` is our Claude API client and `assessment_prompt` is the text holding the comments and the unsafe categories.

You may be asked to put more comments in each request. A larger batch can lower the bill, but quality might slip slightly as the batch grows. The optimal size depends on the use case and might take some experimentation, so try several sizes on our own comments before changing the setting.

Look at `max_tokens` whenever you touch the batch size. That parameter limits the length of Claude's reply, and a reply covering many comments can run longer than one covering a single comment, so the limit might have to go up. The value 2048 comes from Anthropic's example. To see how many tokens a model can output at most, check Anthropic's "All models" table.